The `code-migration` skill in Anthropic's Claude Code Migration Kit is meant for cases where a user wants to migrate, port or rewrite a codebase from one language to another, or asks for a migration feasibility assessment. Its description gives sample requests: "migrate this to Rust", "port our Python CLI to TypeScript" and "should we rewrite this in Go?". It excludes two cases: incremental JS→TS adoption, which it says "needs no machinery", and single-file conversions.